**If we switch the Compliance API back on, does it catch up?**

*I've worked with queues that buffer during downtime and flush afterward. Same behavior for Security posture activities?*

No. Attestation changes made while the Compliance API was off never appear in the Activity Feed, even after it is on again. The same holds for changes from before the feed began recording Security posture activities for your organization. Separately, and rarely, a change of any kind goes unrecorded.

To learn where things stand after a gap, use the Security posture results endpoint, which gives current results. Write any lookup between the two defensively, because that endpoint can omit a control that an activity names.